An admin who moves Claude Desktop devices to the Enterprise Admin Console may want users to find their earlier work listed under the new organization with no prompt to answer. That earlier work stays on each device, and the app can duplicate it locally on that machine without requesting the user's approval. The feature that does this is automatic import, which the console controls with the **Automatically import earlier third-party sessions** switch.